An auction-listing generator pulls an undocumented field out of a Claude API response and has no idea whether it holds a number, a flag or nothing. The developer's first draft converts it to text and guesses with a regular expression.

In the Anthropic Java SDK, that field arrives as a `JsonValue`, and its `accept()` method takes a `JsonValue.Visitor`, an object with one method per JSON type:

```java
import com.anthropic.core.JsonValue;

JsonValue value = client.messages().create(params)
    ._additionalProperties().get("secretProperty");

String label = value.accept(new JsonValue.Visitor<>() {
    @Override
    public String visitNull() {
        return "empty";
    }

    @Override
    public String visitBoolean(boolean value) {
        return "flag";
    }

    @Override
    public String visitNumber(Number value) {
        return "number";
    }
});
```

`visitMissing`, `visitString`, `visitArray` and `visitObject` are available as well. Any method left unimplemented delegates to `visitDefault`, which throws by default. As written, a string value would therefore cause an exception. The developer can implement the remaining methods or override `visitDefault` to supply a catch-all result.